**I understand the individual pieces of tool use with the Claude API, but I keep losing track of the order. What's the sequence from the user's question to the final answer?**

The flow has five steps:

1. Send the user message to Claude along with the tool schema, which is the JSON description of your function.
2. Receive an assistant message containing a text block and a tool use block, the latter naming the tool and its parameters.
3. Extract the tool information and execute the actual function.
4. Send the tool result back to Claude together with the complete conversation history.
5. Receive Claude's final response.

You send something to Claude twice, at steps 1 and 4. Handle the message structure carefully at every step so that Claude has the full context it needs for an accurate response.